**Checklist: before adding a second tool to a Claude insurance chatbot**

Tool work on a Claude support agent starts with an inventory of the external tools or APIs that the prompt should use. Anthropic's car insurance example, written with the Python SDK, begins with one entry: `get_quote`, which calculates a quote. Three places in that example need attention when the inventory grows.

**1. The tool list.** `config.py` holds the model name and a Python list of tool definitions. Each definition has a `name`, a `description` and an `input_schema`, and a new tool is another dictionary in the list. The outline, with details elided:

```python
MODEL = "claude-opus-5-6"

TOOLS = [
    {"name": "get_quote", "description": ..., "input_schema": {...}},
]
```

The list reaches the Claude API as `tools=TOOLS` in the `messages.create` call.

**2. The dispatcher.** The method that runs a requested tool recognizes a single name and rejects every other:

```python
def handle_tool_use(self, func_name, func_params):
    if func_name == "get_quote":
        premium = get_quote(**func_params)
        return f"Quote generated: ${premium:.2f} per month"

    raise Exception("An unexpected tool was used")
```

A tool that appears in `TOOLS` without a branch here triggers that exception when it is requested. The existing branch returns a readable sentence with the premium at two decimal places, and that string becomes the content of the `tool_result` block sent to Claude.

**3. The number of tool rounds.** `process_user_input`, the method that handles each customer message, runs one tool round per input. After sending the tool result, it looks for the first block whose `type` is `"text"` and does not check for another tool request. If there is no text block, it raises "An error occurred: Unexpected response type". The same exception covers a first response with neither a final `tool_use` block nor any text. A conversation that needs two consecutive tool rounds for one message requires changing this method.